A board game publisher is about to sell in a second country. The marketing manager has a translated version of the shop pages, but she worries that the playful style has gone flat, that game terms have changed from page to page, and that one joke may not suit the new audience.

Her concerns line up with brand-voice-localization, a skill in the Brand Tone Skills - Automations.app plugin listed in the Claude marketplace. The skill adapts supplied brand copy for another language or market while preserving four things: the brand voice, factual meaning, terminology and cultural suitability. Its uses include translation review and localization, so it fits both checking the translation she already has and adapting pages that are still untranslated. Since brand-voice-localization works on supplied copy, she provides the shop pages that need adapting for the new market.